**Q: I assumed that uploading my CSV to Claude was all it takes to get a working Excel dashboard. A colleague says there's a setting involved. Is she right?**

She is right. Before asking for the dashboard, check that code execution and file creation is enabled in the Claude app's settings. That capability is essential for Claude to build working Excel dashboards, meaning workbooks with formulas, charts, conditional formatting and interactive elements. Uploading the data file gives Claude something to analyze, but the setting is what lets it create the functioning workbook. A sensible order is to confirm the setting first, then upload your XLSX or CSV file, and then describe the sheets and charts you want.